**Q: I opened a discussion issue for my MCP idea first. Does the issue's number become my SEP number?**

A: No. Under SEP-1850, the Model Context Protocol process proposal created 2025-11-20, a SEP (an MCP proposal) takes its number from the pull request that introduces its file, not from an issue. Draft the file as `seps/0000-{slug}.md`, open the pull request, then rename it to `{PR-number}-{slug}.md` once the number is known.

Using pull request numbers eliminates the race conditions of manual numbering and prevents number conflicts. It also makes a proposal traceable to its discussion and keeps review in one thread. SEP-1850 is Final and stands as a historical record, so later changes aren't reflected in it.